An engineer launching a recipe-planning app on Claude Platform on AWS wants more throughput before a marketing campaign. Out of habit he opens the AWS quota tools that he uses for other services, hoping to raise a number there.

That is the wrong place to look. On Claude Platform on AWS, the Anthropic-operated Claude platform accessed through an AWS account, Anthropic manages rate limits directly and AWS quota systems play no part. His organization is new, so it sits on the Start tier, where all new organizations are placed. He can view the limits on the **Rate limits** page of the Claude Console.

The campaign raises a second consideration. Claude Platform on AWS is subject to ramp limits, which cap how fast an organization's token usage on a model can grow, so his launch plan has to account for the speed of growth too.